**Q: Claude is blocking me and I'm pretty sure I'm on an approved network. My company uses Enterprise with an IP restriction. Who fixes this?**

A: Start with your own IT administrator. In a Claude Enterprise organization that uses IP allowlisting, access is denied whenever a request originates from an IP address that isn't on the organization's allowlist, and users who believe they're being blocked in error should contact their IT administrator. The allowlist is built from CIDR ranges, meaning blocks of IP addresses, that your organization supplied, and a required range that was left out can lock users out of Claude.